**Printed the tool runner's return value and got an object, not a sentence. How do I get Claude's actual reply?**

In the Python Claude SDK, calling `.until_done()` on `client.beta.messages.tool_runner()` (the beta helper that runs the tool loop) gives you a final message, and the reply sits inside it. That message has a `content` attribute, which is a list of blocks, each with a `type`. Loop over the list and print the `text` of the blocks whose type is `"text"`:

```python
for block in final_message.content:
    if block.type == "text":
        print(block.text)
```

In this snippet, `final_message` is the variable that holds the result of `.until_done()`. For a calendar agent, the printed text is Claude's summary of what it checked and scheduled.